Claude Academy's "AI in career planning" lesson, part of the AI Fluency for Students course, divides its subject into three areas. In career mapping, AI supplies information and the student supplies self-knowledge and values. In skill building, AI serves as a coach for developing specific capabilities. In job searching, AI assists with research and practice while the student maintains authenticity.